Catching an error before it reaches the final deliverable is possible when the plan is visible during the run. A flaw then looks like a single wrong step, a one-sentence correction fixes it, and the job continues with no restart. Anthropic says this is how users can redirect Claude Fable 5 in Claude Cowork, where a side panel next to the conversation displays Claude's intended actions, followed by the files being read and written and the tools and skills in use.